# Decision guide: how should an MCP client get its client ID?

An MCP client that reaches a protected server over HTTP needs a client ID that the OAuth authorization server accepts. Under MCP protocol version 2026-07-28, a client that supports both registration approaches should work through the choices below in order.

**First, does the client already hold credentials for this authorization server?** Use pre-registration. The client ID, and credentials where needed, were arranged in advance and are built into the client or typed in by the user. They belong to the authorization server that issued them. The client must store them by `issuer` and never present them to a different authorization server.

**Next, do client and server have no prior relationship?** This is the most common case, and it calls for a Client ID Metadata Document (CIMD). The `client_id` is an HTTPS URL where the client hosts a JSON document, and the authorization server fetches and validates it when an authorization request arrives. The URL must use `https` and include a path. The document needs at least `client_id`, `client_name` and `redirect_uris`, and its `client_id` must match the URL exactly.

**If neither is available,** the client should ask the user for the client ID of a client registered with the authorization server, plus the client secret if one exists.

**Where does Dynamic Client Registration (DCR) fit?** It is deprecated as of `2026-07-28`, so new implementations should choose CIMD. An existing client can try DCR before it prompts the user, provided the authorization server lacks CIMD support and allows registration at runtime through its `registration_endpoint`.